**Questions and Answers: Finding Session, Media and Whiteboard Events in the Zoom Video SDK for Web**

The Zoom plugin for Claude includes an events reference for the Zoom Video SDK for Web, with a quick reference table that groups event names by category.

**Which events does the table give for the connection and the people in a session?**
The Session row holds only `connection-change`. The Participants row holds `user-added`, `user-removed` and `user-updated`.

**What appears under Video?**
Four events are listed there: `peer-video-state-change`, `video-capturing-change`, `video-dimension-change` and `video-active-change`.

**Where is `active-speaker` filed?**
It belongs to Audio, which it shares with `current-audio-change`, `host-ask-unmute-audio` and `auto-play-audio-failed`.

**Which category contains `passively-stop-share`?**
That event is in the Share row, together with `active-share-change`, `share-privilege-change` and `share-content-change`.

**Does the table include the whiteboard?**
It has no whiteboard row, but the reference documents two whiteboard events separately. One is `whiteboard-status-change`, which fires on a change of whiteboard status and passes a `WhiteboardStatus` value. The other is `peer-whiteboard-state-change`, which fires when the whiteboard state of a peer changes.

**What does the peer whiteboard payload look like?**
It contains an `action` that is `'Start'` or `'Stop'` and a `userId` that is a number. The video event `peer-video-state-change`, which fires when a remote participant starts or stops video, has the same shape.

```typescript
client.on('peer-whiteboard-state-change', (payload: {
  action: 'Start' | 'Stop';
  userId: number;
}) => {});

client.on('peer-video-state-change', (payload: {
  action: 'Start' | 'Stop';
  userId: number;
}) => {});
```